Ranking a deduplicated vulnerability finding means answering six questions. Can an attacker reach it from a real entry point? Does untrusted input arrive at the sink unsanitized? What must be in place first, such as a non-default setting, specific feature flag or narrow timing window? Is a login or admin role required? Can data be changed or only read? Does the damage hit one user or everyone, a tenant or the platform, userland or the kernel? Anthropic names these reachability, attacker control, preconditions, authentication, read vs. write and blast radius in its May 2026 guide "Using LLMs to secure source code."